**My colleague and I both got a "comment" error on Security posture. Same problem?**

Not necessarily. The Security posture page in claude.ai has two look-alike messages about an attestation's comment:

- "This control's attestation has a comment that this page no longer shows for your organization"
- "This attestation may have a comment that couldn't be loaded."

Compare the meaning and the timing, because the text claude.ai displays can differ from these quotations in wording or in language. The first message shows up only after you click **Attest** in the dialog box. The second is visible on the attestation and in the dialog box, where **Attest** can't be clicked.

If your text matches neither meaning, you may be looking at something else: the page can also refuse a save for other causes, with other messages.